**I inherited a codebase and I'm chasing a test that fails maybe one run in ten. Claude Code's first answers feel too quick. Can I get it to dig deeper?**

Raise the effort level, which controls how long Claude thinks. Type one of these in your Claude Code session:

```
/effort high
/effort xhigh
```

Higher effort suits work where correctness hinges on cases that are easy to miss. A flaky test is one. Others are a bug in code someone else wrote, or a schema change where Claude has to track down every reader of the old shape. At these levels Claude examines more edge cases and verifies more of its work before it replies. Expect to pay for that checking in extra time and extra tokens.